Events that a Claude Managed Agents session produces before its event stream opens are not delivered on that stream. A client that sends a message and only then connects can therefore miss whatever happened in between. Reversing the order avoids the gap: connect, then send. This sequence is called the stream-first pattern, shown here with the TypeScript SDK's beta session API.

```typescript
// 1. Open the stream
const stream = await client.beta.sessions.events.stream(session.id);
// 2. Send the message
await client.beta.sessions.events.send(session.id, {
  events: [{ type: "user.message", content: [{ type: "text", text: "Review the auth module" }] }],
});
```